Priya's team runs its workloads on rented servers that have no monitor or desktop attached. She is preparing one of them to host a program that joins video sessions, and she wonders whether a machine like that needs extra audio setup.

It does, according to the Session Join Pattern guide in the partner-built Zoom plugin from Anthropic's knowledge-work-plugins repository. For running the Zoom Video SDK on headless Linux, meaning a system without a display, the guide adds a step to its prerequisites. It installs `pulseaudio` and writes a small configuration file, `~/.config/zoomus.conf`:

```bash
sudo apt install -y pulseaudio
mkdir -p ~/.config
echo "[General]" > ~/.config/zoomus.conf
echo "system.audio.type=default" >> ~/.config/zoomus.conf
```

The first `echo` writes the `[General]` section header to the file, and the second appends the line `system.audio.type=default` beneath it. Priya runs these commands in addition to installing the guide's general system dependencies.